CCUs, short for Claude Consumption Units, denominate all usage of Claude Platform on AWS, the Anthropic-operated Claude offering that you reach through an AWS account. Usage is metered every hour, and AWS Marketplace invoices it monthly in arrears, so the charge appears on your AWS bill after the usage has occurred. A CCU is not a prepaid credit. You hold no CCU balance and make no CCU commitment.